**`claude plugin eval` and skill-creator compared**

`claude plugin eval` and the skill-creator plugin both automate the baseline comparison for Claude Code skills, which means running prompts with and without a skill and comparing the results. `claude plugin eval` is for a skill that ships in a plugin. The skill-creator plugin is for iterating on a single skill inside a Claude Code conversation, and it runs a similar loop with its own `evals/evals.json` format. The eval formats of the two tools aren't interchangeable.